For Claude Fable 5.1, a clear goal matters more than step-by-step instructions: the model can run very long tasks without much guidance on methodology, particularly when it knows what the objective is. One kind of prompting still pays off. On complex asynchronous workloads, where nobody is standing by to reply, the prompt should nudge the model not to end its turn while work remains undone.